**There's no token file to inspect, since our SDK token provider keeps the Idira SWA credential in memory. How do I view the claims Anthropic will see?**

Fetch a JWT-SVID (the short-lived token from Idira Secure Workload Access, SWA) yourself and decode it. Set `SPIFFE_ENDPOINT_SOCKET` to the SWA Agent socket, then run this Python with py-spiffe where the workload runs:

```python
import base64, json
from spiffe import JwtSource

with JwtSource() as source:
    svid = source.fetch_svid(audience={"https://api.anthropic.com"})
payload = svid.token.split(".")[1]
claims = json.loads(base64.urlsafe_b64decode(payload + "=" * (-len(payload) % 4)))
print(claims["iss"], claims["sub"], claims["aud"], claims["exp"] - claims["iat"])
```

Location matters: from a debug container or host shell that your node group's policy doesn't match, SWA issues no JWT-SVID. Compare the output with your Workload Identity Federation issuer and rule.